**Which `ant` release added which Claude 5-series model?**

*I'm pinning the CLI version for CI. When did Opus 5 and the 5.5 models show up?*

The Anthropic CLI (`ant`) added them in these releases:

| Model | Version | Date |
|---|---|---|
| `claude-opus-5` | 1.21.0 | 2026-07-24 |
| `claude-opus-5-5` | 1.35.0 | 2026-09-22 |
| `claude-sonnet-5-5` | 1.36.0 | 2026-09-28 |
| `claude-haiku-5-5` | 1.39.0 | 2026-10-07 |

Version 1.39.0 is the earliest release that includes all four. That release also added lifecycle stage fields and a lifecycle stage filter to `/v1/models`, so the model list can be filtered by lifecycle stage.